**Q: Ran a Managed Agents dream. Where's the ID of the store it wrote?**

A: Look in the dream's `outputs` array, which contains the new memory store that the dream wrote. In Claude Managed Agents, a dream reads an existing memory store and session transcripts and writes its results to a new store. Anthropic's "Agents that remember" workshop retrieves the dream with the preview `ant` CLI, filters `outputs` for the `memory_store` entry with `jq`, and then lists what was written:

```bash
MEM_OUT=$(ant beta:dreams retrieve --dream-id "$DREAM" --format json \
 | jq -r '.outputs[] | select(.type=="memory_store") | .memory_store_id')

ant beta:memory-stores:memories list --memory-store-id "$MEM_OUT"
```

Here `$DREAM` holds the ID returned by `ant beta:dreams create`. The workshop then suggests opening the new store in the Console to compare its file organization against your live store.